The MXC backend of the Anthropic Sandbox Runtime (srt), an experimental Windows backend, has a list of working features in the project's README. The network fence works, so only the proxy is reachable. Reads are allowed everywhere on the system drive except the deny-list. Writes are allowed only inside `allowWrite` and the host's temp folder, addressed by its full path. Per-command `allowRead`/`allowWrite` and credential masking of environment variables work, and so do everyday tools such as cmd, PowerShell, git, node and whoami.